Shoppers at a beekeeping supply store ask about hive parts, and each question goes to the Claude API along with the full catalogue. The developer assumes that caching the catalogue means faking an extra exchange, with the catalogue in one turn and the question in another.

One user message is enough. Its `content` can be a list of text blocks, and prompt caching lets a `cache_control` marker (a breakpoint that ends the cached prefix) sit on an individual block:

```json
"messages": [{"role": "user", "content": [
  {"type": "text", "text": "<shared context>", "cache_control": {"type": "ephemeral"}},
  {"type": "text", "text": "<varying question>"}
]}]
```

The catalogue fills the first block, which carries the marker and must stay byte-identical across requests. The shopper's question fills the second block and has no marker, because it differs every time. Putting the breakpoint on the question would make each request write its own cache entry that nothing ever reads.